A warehouse ticketing system builds a list of opening messages for each ticket and passes it along when starting an agent. Most tickets begin processing immediately, yet a few never start. The stalled tickets turn out to be those with no notes, which produce an empty list.

The system uses `initial_events`, the optional array of events sent when creating a session in Claude Managed Agents (beta). A non-empty list starts the agent loop in the same call: the session is created directly in the `running` status, with no further request. An empty list is equivalent to omitting the field, so the ordinary two-step lifecycle applies and work waits for a user event.

The developer has two fixes. He can make sure the list always holds at least one `user.message` event, or send a user event later for tickets that began with an empty list.